Sometimes only one branch, one pull request or one commit needs a vulnerability check, and at other times the full repository does. Both cases are covered in Claude Code by the Claude Security plugin, which can limit its scan to a diff or a single commit as well as examine everything. It can also draft fixes: findings that you select become patches, and you remain the person who reads them and decides whether to apply them.